**Q: I've just edited a draft heavily. How should I word the feedback so my /my-voice skill in Claude Cowork keeps all of it?**

Name each rule specifically, then ask Claude for two things: save the rules in the skill, and add your edited draft to the skill's examples. For instance:

```
Update /my-voice with what I just changed in that draft: I never open with "Hope you're well," I use "folks" not "team," I lead with the ask before the context, and I sign off with just my first initial on internal mail. Save those as rules in the skill and add this edited draft to the examples so future drafts match it.
```

Those four rules are samples, so swap in your own habits. The saved rules and the added example give future drafts something to match.